Replies from a bicycle-repair booking assistant arrive fast enough, and no customer has complained about waiting. The shop chain's developer is worried about something else: the monthly Claude API bill keeps climbing. She has used `/claude-api latency-optimize` before and wonders whether to run it again.

That workflow aims at a different number. In the claude-api skill, `latency-optimize` cuts time per completed task, meaning the wait that the application's users feel. Spend belongs to its sibling workflow, `cost-optimize`, whose guide is `shared/cost-optimization.md`. Since dollars are her problem and seconds are not, she asks Claude for `cost-optimize`.

If Claude offers that sibling in the middle of latency work, agreeing only starts it. The sibling's sign-offs and its billed runs each still need their own yes from her.